A conference producer has grown used to the helper built into her event software. Her team now does its planning in Claude, and she wonders whether moving the work there means giving up some of what that helper could do.

The software is RSVPify, and the helper is Cue, RSVPify's in-app assistant. The RSVPify listing in the Claude marketplace addresses her question directly: "Every action RSVPify's in-app Cue assistant can take is available here, so Claude can drive your event program end-to-end." The word "here" refers to the RSVPify connector, which links Claude to the platform.

By the listing's account, then, any action she would have asked Cue to take inside the app is one she can request from Claude through the connector, in the same conversation where she builds event websites, manages guests and sends campaigns.